**Claude API keys without a Workspace**

Some API keys belong to the organization instead of to a Workspace. That is possible only for Admin API keys and for keys bound to a principal (the User or Service Account a key acts as). The Claude API marks such a key by setting the `scope` field of its `APIKey` object to the organization form:

```json
"scope": {"type": "organization"}
```